**When to upgrade to a bigger model**

A model upgrade is the final option in the prompt-first workflow of Claude Academy's Introduction to Evals course. Keep changing the prompt and rerunning the eval for as long as the score moves. When the score stops moving short of your accuracy floor, the minimum score you require before using a model, the model lacks a capability. Only then is it time to switch to a bigger model.